**What goes in the settings file so `/login` uses our Claude apps gateway?**

*I'm new to administering Claude Code. When someone types `/login`, I want it to go to the gateway we host. What do I actually write?*

Two login keys in Claude Code's `managed-settings.json` do the routing. Set `forceLoginMethod` to `"gateway"`, and set `forceLoginGatewayUrl` to the address of your Claude apps gateway:

```json
{
  "forceLoginMethod": "gateway",
  "forceLoginGatewayUrl": "https://claude-gateway.internal.example.com",
  "parentSettingsBehavior": "merge"
}
```

Replace the example URL with your own and deploy the file to every device. The third key isn't a login key. `"parentSettingsBehavior": "merge"` is there so that Claude Desktop can keep delivering the egress allowlist to the Claude Code sessions embedded in it.